**Do MCP annotations settle when a human has to approve a tool call?**

*I build an MCP client. I figured the Tool Annotations Interest Group had worked out how hints like `destructiveHint` tie into user approval and security. Has it?*

Its charter hasn't settled that. How annotations should interact with trust, security, and human-in-the-loop requirements appears there as an open question for the MCP Tool Annotations Interest Group to discuss.

Related work exists in draft form. SEP-1913, Trust and Sensitivity Annotations, is on the group's discussion agenda with Draft status, and it spans the interests of both this group and the Security IG. The Tool Annotations group collects use cases from client authors and host applications, so your experience is relevant. It issues recommendations, while binding changes to the Model Context Protocol come through the SEP process.